**Packing a Zoom screen share frame into one OpenCV matrix**

Before a Zoom screen share frame is converted with OpenCV, the partner-built Zoom plugin's Windows Meeting SDK example (anthropics/knowledge-work-plugins) packs its three planes into one buffer. The order is Y from `GetYBuffer()`, at width × height bytes, then U from `GetUBuffer()` and V from `GetVBuffer()`, at (width/2) × (height/2) bytes apiece. The destination is a `CV_8UC1` `cv::Mat` that is `width` columns wide and `height + height/2` rows tall. The layout follows the YUV420 (I420) format in which the SDK delivers share data, as a `YUVRawDataI420` object.

```cpp
int width = data->GetStreamWidth();
int height = data->GetStreamHeight();
cv::Mat yuvFrame(height + height/2, width, CV_8UC1);
memcpy(yuvFrame.data, data->GetYBuffer(), width * height);
```